**Q: I've been matching Zoom Video SDK report operations by ID, and I assumed they all begin with `vsdkReport`. Does that hold for the webhook logs too?**

It doesn't. Webhook logs come from `GET /videosdk/report/webhook_logs`, and that operation's ID is `getWebhookLogs`. Of the five operations under the Video SDK Reports tag, it is the only one without the `vsdkReport` prefix; the other four are `vsdkReportCloudRecording`, `vsdkReportDaily`, `vsdkReportOperationLogs` and `vsdkReportTelephone`. A match on that ID prefix therefore finds four operations and misses the webhook logs, whereas the path prefix `/videosdk/report/` is common to all five. The IDs are listed in `video-sdk-api.md`, part of the partner-built Zoom plugin for Claude in anthropics/knowledge-work-plugins.